Sofia's company uses Claude Platform on AWS, and a central account holds the keys for all teams. She wants one of those AWS KMS keys to encrypt a Workspace that lives in a different AWS account, and she isn't sure what value to send or which keys qualify.

She uses `external_key_id` in Update Workspace (`POST /v1/organizations/workspaces/{workspace_id}`, beta organization API), which attaches a customer-managed encryption key (CMEK) and requires CMEK to be enabled for the organization. On Claude Platform on AWS, the value for an AWS KMS key is the key's ARN. The organization's own key must be a single-Region key in the same Region as the Workspace.

Because Sofia's key is outside the Workspace's AWS account, it can be attached only by updating an active Workspace. The attachment is write-once, so she checks the ARN before sending.

```json
{
  "external_key_id": "<AWS KMS key ARN>"
}
```